When a batch of supplied comments needs triage and draft responses, the Social Posts Skills - Automations.app plugin in the Claude marketplace has a skill for it. The drafts are respectful, human-reviewed public replies or suggestions for private follow-up, and the skill neither sends nor moderates content. Its name is social-community-reply-drafts.